**Q: Which capability do I declare so my MCP server can run sampling from a background task? I saw `sampling.standalone` mentioned somewhere.**

SEP-2260 gives you none to declare. That Model Context Protocol proposal, created 2026-02-16, considered adding `sampling.standalone` or a similar capability flag for servers wanting to send requests outside a client request, and rejected it, so it adds no such opt-in. It prohibits background sampling and keeps sampling during a client request, as in this Python tool handler:

```python
@mcp.tool()
async def analyze_data(data: str, ctx: Context) -> str:
    result = await ctx.session.create_message(
        messages=[SamplingMessage(role="user", content=...)]
    )
    return result.content.text
```

A server with background tasks that invoke such requests needs an alternative design. SEP-2260 is a historical record, so confirm present requirements in the current MCP specification.